Answering a slow tool call straight away with `status: "running"` is the pattern that the Claude API calls async tools. Choosing it settles how the agent loop gets built: you write the code that calls the API, runs the tools and returns results yourself. The SDK helper that would normally do this work, the beta tool runner, does not support async tools, so this is an exception to defaulting to it.